**Storage limits for legacy Claude artifacts**

Legacy artifact storage in Claude is limited to 20 MB per artifact and accepts text only, so images, files, and binary data can't be stored. A legacy artifact is one made in a chat before September 16, 2026. Be careful with unpublishing: taking a legacy artifact out of publication permanently deletes all the data it has stored. Storage for artifacts is available on Pro, Max, Ultra, Team, and Enterprise plans, on Claude on the web and Claude Desktop.